**`ThreadUnsupportedRequestErrorDetails` (Claude Messages API)**

`ThreadUnsupportedRequestErrorDetails` is an error-detail object in the Claude Messages API whose `error_code` is `"thread_unsupported_request"`. It also has `unsupported`, an optional array of `ThreadUnsupportedFeatureName` values that may be null. Every entry in that array names a request field or an organization setting that Threads do not support. Anthropic's API reference gives one instruction for unfamiliar entries: "On a value you do not recognize, send the full conversation without `thread`."

```json
{
  "error_code": "thread_unsupported_request",
  "unsupported": ["context_management"]
}
```